# Decision guide: MCP Inspector secrets on a host with no keychain

The MCP Inspector prefers the OS keychain for OAuth tokens, client secrets and stdio `env` values. Its keychain probe fails on Linux without libsecret or a running Secret Service, on a headless server or SSH session with no D-Bus session, and on Android/Termux. On those hosts the Inspector writes to `~/.mcp-inspector/secrets.json` without being asked, and the file is plaintext unless you provide a key.

The file's `0600` mode blocks other non-root users. It does not block root, backups or copies of your home directory, or programs running under your account, and that last group includes the stdio servers that the Inspector launches.

**Can the machine run a keychain?** Install libsecret and run a Secret Service such as `gnome-keyring`, or start the Inspector inside a desktop session. At the next start, the secrets are moved from the file into the keychain and the file is deleted.

**Must secrets persist with no keychain available?** Encrypt the file with a generated key. `MCP_INSPECTOR_SECRET_KEY_FILE`, which names a file holding the passphrase, is the preferred variable. `MCP_INSPECTOR_SECRET_KEY` holds the passphrase directly. Encrypted secrets on disk still carry moderate risk.

**Is retyping acceptable?** Set `MCP_INSPECTOR_SECRET_STORE=memory`. Secrets are then never written to disk, and you enter them again in each session.

**Do you use `mcpdo`?** This experimental connection client ships in the same package as a separate binary. Its commands and its daemon run as separate processes, so it never falls back to the `memory` store and takes the file store in its place.